**How did Anthropic set up the research benchmark behind its Claude cost comparisons?**

Asked by a newcomer: I keep seeing DeepResearch Bench II cited next to Claude model costs. What is it, and how was it run?

DeepResearch Bench II (Li et al., 2026) contains 132 research tasks spread over 22 domains. Answers are graded against binary rubrics derived from expert work. For its Claude Platform cost-optimization measurements, Anthropic did not run all 132. It took a 50-task subset covering every theme, split evenly between English and Chinese. Every setting (a model paired with an effort level) ran on the Messages API with adaptive thinking turned on. The agent got one attempt per task, and each setting was run 3 times. Claude Fable 5.2, measured before its release, covered 46 of the 50 tasks.